`tool_choice` has two types that Claude Fable 5.2 rejects: `any` and `tool`. Both count as forced tool use, and a Claude API request to `claude-fable-5-2` that sets either of them returns a 400 error. Code written to force tool use through one of these types therefore has to drop that setting before it can run against Claude Fable 5.2.